Kwame is writing a short how-to for the warehouse supervisors who will add his inventory lookup tool to Claude Desktop. Some will double-click the file, some will drag it in, and some will use the menus. He wonders whether he needs three separate walkthroughs.

Beyond the first step, one walkthrough covers everyone. The tool is an MCP Bundle (`.mcpb`), a zip archive with a local MCP server and a `manifest.json`. Double-clicking the file, dropping it into the Claude Desktop window, and choosing it under **Settings > Extensions > Advanced settings > Install Extension…** each open an installation UI. There the user reviews the extension details and permissions, configures required settings, grants permissions, and completes installation. Kwame lists the three entry points at the top of his how-to and then describes those four actions once.